**`initial_events.system_message.content`**

In the Anthropic Terraform provider's `anthropic_beta_deployment` data source, `initial_events.system_message.content` is a read-only list of system content blocks to append. It is text-only. A block has one attribute, `text`, and inside it a string also named `text` carries the text content. The enclosing `initial_events` list holds the events that each session of the deployment receives immediately after creation.

```text
initial_events.system_message.content.text.text   (String)
```